Claude for Financial Services is meant for professionals whose work involves financial data and investment analysis. Four groups make up its intended audience: investment analysts at private equity firms and hedge funds, corporate finance teams, investment banking analysts, and portfolio managers and asset managers. These users rely on Claude for help with research tasks, financial models and investment documentation.